**A code review question about aliases and snapshots**

During a pull request review, one developer asks another how an alias relates to a pinned snapshot, and what that means for the Claude model ID in their configuration, `anthropic.claude-opus-5-5`, which names Claude Opus 5.5 on Amazon Bedrock. Rather than guess, they can read Anthropic's explanation of how IDs, aliases and pinned snapshots work. It appears at https://platform.claude.com/docs/en/about-claude/models/model-ids-and-versions, on the Claude Platform page titled "Model IDs and versioning."